A curriculum coordinator wants the teacher plan and all three student worksheets to share one color when they come out as Word files, but she might want one handout to look different so that it is easy to pick out of a stack.

On the Word path of the `k12-lesson-differentiation` skill (anthropics/k12-teacher-skills), styling is set in `differentiation.json`, the file the renderer reads. The top-level `theme` applies to all four documents: `teacher_plan`, `worksheet_group_a`, `worksheet_group_b` and `worksheet_group_c`. Its schema is short:

```
theme: {primary: "#…"}
```

One setting at the top of the file therefore styles the whole set. Per-document `theme` overrides remain available, so a single document can carry its own `theme` while the others follow the top-level one.